`display_name`, `allowed_hosts` and `auth` make up a request that adds a Claude Tag Bundle credential through the Claude Tag API (beta, Claude Enterprise only). They give the credential's name, the service's hosts and the secret; the C# and Go SDKs write the last one as `Auth`. Claude can use the credential with every HTTP method, and all paths are covered unless you send path prefixes. In Python, with a `client` and a `secret` already defined:

```python
client.beta.organization.claude_tag.bundles.credentials.create(
    "capp_011CZkZjLP1cWxj5EtMmdgbq",
    display_name="Billing API",
    allowed_hosts=["billing.example.com"],
    auth={
        "type": "bearer",
        "headers": [{"name": "Authorization", "value": f"Bearer {secret}"}],
    },
)
```